A veterinary clinic chain wanted to stop emailing its IT staff about Claude security gaps that were already fixed, so a developer muted every item rated as passing. One muted item turned out to be a setting that nobody had put in place.

The rating came from Security posture, the claude.ai page that compares an organization's Claude settings with Anthropic's recommended controls. A control gets `passed` in two ways: it meets the recommended value, or an attestation (a person's recorded statement about the control) of `completed` or `accepted_risk` is in effect. An accepted risk rates an automatic or manual control as Passed even though the control is missing.

Muting on `passed` alone therefore hides known gaps. The developer should treat controls with an accepted risk in effect as a separate group; the Compliance API's Activity Feed records who accepted which risk, when, and until when.